A delegation instruction for Claude Fable 5 tells the model how to work with subagents, the helper agents that take on parts of a task. It covers what to hand off, what to do in the meantime and when to step in:

```text
Delegate independent subtasks to subagents and keep working while they run. Intervene if a subagent goes off track or is missing relevant context.
```

Only subtasks that are independent are named as candidates for handing off, and the model carries on with its own work during the wait.